Rank tracking is one area of search engine optimization (SEO) work that has its own tools in a Claude marketplace plugin. A user will find `create_rank_tracker`, `add_rank_tracking_keywords` and `estimate_rank_tracker_cost` in its tool list, along with a separate tool named `create_project`. All four belong to OpenSEO, the plugin whose claude.com listing carries the tagline "SEO made simple."